# Decision guide: when to fork the conversation in Claude Code

A fork is a kind of Claude Code subagent. An ordinary subagent starts with fresh context and the prompt it is given, while a fork inherits the entire conversation so far.

## Choose a fork when

- **The briefing would be too long.** If any other subagent would need too much background to be useful, a fork already has it.
- **You want to compare approaches.** Several forks can try different routes in parallel from one starting point.

## What goes in and what comes out

| Direction | Content |
| :- | :- |
| Into the fork | The parent conversation's system prompt, tools, model, and message history |
| Back to the parent | Only the final result, because the fork's tool calls stay out of the parent conversation |

## Who starts it

Claude can start a fork on its own while fork mode is on. Fork mode is on by default from Claude Code v2.1.302, and in an interactive terminal session from v2.1.232. You can start one yourself with fork mode on or off, by typing `/subtask` and a task:

```text
/subtask draft unit tests for the parser changes so far
```

Claude Code takes the fork's name from the first words of that task.

## Which command to type

The right command depends on whether Claude Code's agent view is turned off.

| Agent view | `/subtask` | `/fork` |
| :- | :- | :- |
| Not turned off | Starts a forked subagent | Copies the whole session into a new background session |
| Turned off | Not available | Starts the forked subagent |